**Which speed-ups on the Claude API raise my bill?**

*Short version, please: which latency options cost extra?*

Among the levers (changes you can make to shorten the wait) for a Claude API application, these cost extra money:

- fast mode
- pre-warming
- a longer cache duration
- keep-alives
- hedged requests
- concurrent subagents
- a larger model
- a higher effort level

Claude Code's `/claude-api latency-optimize` workflow treats these as paid levers. Before one is measured, the workflow checks it against your limit on cost per task, and asks for that limit if you haven't set one. What each lever adds comes from its live documentation page, so look up the current price before you budget for it.